# Notebook walkthrough: three cells to a reply from Claude Opus 5.6

This notebook uses the Python SDK with Claude Models on Google Cloud (Anthropic managed). It assumes that the subscription, the `roles/claude.user` role and Application Default Credentials are in place, and that the project and workspace ID are exported as `ANTHROPIC_GOOGLE_CLOUD_PROJECT` and `ANTHROPIC_GOOGLE_CLOUD_WORKSPACE_ID`.

**Cell 1: the client.**

```python
from anthropic import AnthropicGoogleCloud

client = AnthropicGoogleCloud()
```

Keep these two lines handy. Other samples in the Claude documentation build the Claude API client and read an API key, and putting this import and this constructor in place of theirs is how such a sample runs here. The client is in beta.

**Cell 2: the request.** If you have a zero data retention (ZDR) arrangement, confirm that it applies to Claude Opus 5.6 before running this cell.

```python
message = client.messages.create(
    model="claude-opus-5-6",
    max_tokens=1024,
    messages=[{"role": "user", "content": "Hello, Claude"}],
)
```

**Cell 3: the result.**

```python
print(message)
```

No URL appears in any cell. With the base URL unset, the client derives it from the project, location and workspace ID, and the latest version selects, for every request, either the workspace base URL or the `claudeOrganization` one that omits the workspace. That automatic choice applies only while you haven't set the base URL yourself, for example through `ANTHROPIC_GOOGLE_CLOUD_BASE_URL`.

No location appears either, so the default `global` applies, and that is the value to keep. Location doesn't control where inference runs. US-only inference is a per-request setting, `inference_geo: "us"`.